**Q: I'm building my first MCP server for Claude, and setting up logins looks like a lot of work. Can I just leave it open?**

Only if every one of its tools is safe for anyone on the internet to use. An MCP server with no sign-in runs its tools for anyone who has its URL. A tool counts as safe when it meets three conditions: it reads only public data, it changes nothing, and it costs you little to run. A server that searches public help pages passes, so it can skip sign-in the way a public website does. A server that searches a staff handbook or books meeting rooms fails, and it needs an API key or OAuth sign-in instead.